**What causes an `organization_binding_mismatch` drop, and what does not**

An `organization_binding_mismatch` drop results from routing: a Claude Sonnet 5.5 `thinking` block arrived from an account that neither produced it nor is linked to the producer. The history was not necessarily touched. For that reason `prefix_mismatch_behavior`, the setting that chooses between `"error"` and `"drop_block"` when earlier conversation has been edited, has no influence here, whichever value it holds. Thinking blocks produced by models earlier than Claude Sonnet 5.5 are outside this account binding and are not dropped for this reason.